**Q: Do I have to call Claude again to regenerate my test cases every time I run an eval?**

No. Save the generated dataset to a file and reuse it. The Claude Academy course "Claude with Google Cloud's Vertex AI" does this in Python:

```python
dataset = generate_dataset()

with open('dataset.json', 'w') as f:
    json.dump(dataset, f, indent=2)
```

Here `generate_dataset()` is the course's function that asks Claude for test cases and returns them as parsed JSON, an array of objects with a `"task"` property. Running the code creates a `dataset.json` file in your notebook directory containing all the test cases. That file is then ready to use in the next steps of the prompt evaluation workflow, where the tasks are fed into the prompt being tested.